**Q: I ran `claude ultrareview` on my pull request and nothing showed up on GitHub. I thought it commented automatically?**

It doesn't by default, because `--no-post` is the default behavior and the findings go to stdout. To publish them, add `--post` when the target is a `github.com` pull request. Claude Code then posts the finished findings to the PR as a single plain comment, and that comment comes from your own GitHub account:

```bash
claude ultrareview 1234 --post
```

Both `--post` and `--no-post` require Claude Code v2.1.227 or later.